A go-to-market team that wants Claude to bring call summaries and deal context into a channel conversation needs Gong connected to Claude Tag. Once an admin adds that connection, members can ask @Claude for this Gong information in each channel that has the connector turned on. The piece that makes this possible is the Claude Tag Gong connector.